Halfway through a session, Ravi finishes some routine cleanup in his game's build scripts and turns to the save-file code, where he wants tighter control over what the assistant does. He is about to quit and start again, assuming the behavior is fixed when a session begins.

No restart is needed. In Claude Code, pressing Shift+Tab at any time moves to the next mode, in this order:

Auto → Manual → Accept edits → Plan

Ravi's terminal session began in auto mode, the default for new terminal and VS Code sessions, where Claude works without routine prompts while a separate classifier model checks actions such as shell commands. One press of Shift+Tab takes him to manual mode, where Claude asks before changing a file or running most commands. Further presses reach Accept edits, then Plan, and the cycle comes back around to Auto.